Every quote in Cowork would stall on labor, burden and margin, and each morning report would show downtime without a price, if rates could be set only through environment variables. A plugin running in Cowork has access to neither environment variables nor a protected per-organisation store. In Claude Code the variables do serve as the secret side of config, stay supported and win when set. Closing the Cowork gap is the reason the Claude for Manufacturing plugin also provides its plant profile route for rates.